**We run a Claude Managed Agents job overnight with no one around. To keep it from stalling, I plan to reply "allow" to any tool call that pauses. What does that reply look like in TypeScript?**

The reply is a `user.tool_confirmation` event, but change the plan: never answer `allow` to every paused call, and answer `deny` when the run is unattended. For your overnight job, the beta SDK call is:

```typescript
await client.beta.sessions.events.send(session.id, {
  events: [
    { type: "user.tool_confirmation", tool_use_id: event.id, result: "deny" },
  ],
});
```

Here `event` is the paused call, the one whose `evaluated_permission` is `"ask"`, and its `id` goes in `tool_use_id`. The `result` is `"allow"` or `"deny"`. Your own code supplies that verdict, either by asking a person or by applying a rule you wrote.